"The old default is restored, so can I disable the stray key now?" asks a junior engineer at a subtitle-translation studio. For a few days, the studio's Google Cloud Storage bucket had used a different default encryption key by mistake, and the team has just put the original back by reapplying its setup file.

The answer is no. The bucket is customer-owned storage for Enterprise Frontier Safeguards (beta), where Anthropic requires the default key at each attach to match the key from activation. Setting the default back satisfies that check, but it does nothing to the objects written while the other key was in place. Those objects are still encrypted with the other key.

The studio should leave that second key enabled, and then send the Admin API attach request again to connect the bucket to its Claude workspace.